**Why a command in Claude Desktop's Code tab can still edit a protected folder**

An Enterprise owner may lock a folder against edits and then see a file there change during a session in the Code tab of Claude Desktop. Commands, hooks and MCP servers running in that tab remain able to modify the folder and to reach folders beyond it. The restriction binds nothing except Claude's own file tools. That is the scope of the "Read only" mark on an allowed workspace folder, set under Organization settings > Capabilities (beta, Enterprise plan, Claude Desktop 4.29.0 or later).